**Refactoring journal: removing a hand-written history trimmer from a Claude language-practice app**

**Monday.** Our Python app lets learners practice Spanish with Claude in one continuing chat. To keep requests small, we cut the history before each Messages API call:

```python
messages = messages[-20:]
```

This throws early turns away completely, including the learner's stated goals. Removing the line and sending everything is no fix, because response quality declines as a conversation grows and the chat could eventually outgrow the context window.

**Tuesday.** I looked at threshold compaction, currently in beta. It swaps older conversation content for a concise summary, so the active context stays small while a digest of the early turns remains. It is best suited to two cases: multi-turn chats that users should keep for a long time, and task-oriented prompts whose follow-up work, often tool use, might exceed the context window. We are the first case.

**Wednesday.** The feature is opt-in on the Messages API, so our existing calls never compacted. I moved to `client.beta.messages.create` and added two arguments:

```python
betas=["compact-2026-01-12"],
context_management={"edits": [{"type": "compact_20260112"}]},
```

With nothing else configured, compaction starts at 150,000 input tokens.

**Thursday.** The slicing line is deleted. Once the threshold is reached, the response includes a `compaction` block holding the summary. Our only duty is to append every response in full:

```python
messages.append({"role": "assistant", "content": response.content})
```

On the request after a compaction, the API itself drops all content blocks ahead of the `compaction` block and continues from the summary.